`claude_artifact_sent_to_partner` is a Claude Compliance API activity (`GET /v1/compliance/activities`) for a member using "Send to …" on an artifact. A file exported from the artifact is made available over a temporary link for the chosen partner to fetch; a partner is a third-party application listed in Claude's connector directory. One activity is recorded per send, in the artifact owner's organization with the sending member as actor, whether or not the partner retrieved the file. The partner's own import, the file's name and its contents are not recorded.